**Syncing everything after a pull**

A real-estate listing team defines its Claude Managed Agents resources as files in a repository. After each merge, a developer retypes a growing list of agent and environment paths to push the changes, and she occasionally forgets one.

The list already exists. The `ant apply` command of Anthropic's `ant` CLI (2.18.0 or later) records each resource it applies in `claude-lock.json`, a file committed to the repo. Run with no file arguments, it reconciles every file that `claude-lock.json` already tracks:

```sh
ant apply
```

It updates the same resources instead of creating duplicates. The bare form covers tracked files, so she names a newly written file explicitly the first time:

```sh
ant apply agents/listing-writer.md
```

Passing `.` or a directory does something different. It walks the tree to any depth and applies everything that looks like a resource.